**True or false: five statements about Field monitor in Claude Managed Agents**

Field monitor is a quickstart template whose agent scans software blogs for a topic and writes a weekly brief. Each statement below concerns its agent definition (`agent.md`) or its deployment, the YAML file that runs the agent.

**1. "The digest runs every morning at nine."** False. The deployment's timetable is:

```yaml
schedule:
  type: cron
  expression: "0 9 * * 1"
  timezone: America/Los_Angeles
```

The last cron field is the day of the week, and `1` is Monday. The run happens once a week, on Monday at 9:00 Los Angeles time.

**2. "`amount: "500"` allows five hundred dollars."** False. A Managed Agents budget amount is counted in cents, so the limit below is $5.

```yaml
budget:
  type: limit
  max_list_cost:
    currency: USD
    amount: "500"
```

**3. "The effort setting is part of the model block."** True. The frontmatter of `agent.md` indents `effort: low` under `model`, directly below `id: claude-opus-5-6`. It does not appear at the top level.

**4. "Influential authors are reported inside the theme clusters."** False. The prompt asks for them in a list of their own, called the "who to follow" delta. It names the people whose posts drove the most discussion during the window, judged by HN points, citations and RT velocity.

**5. "The deployment ships with no vaults."** True. It contains `vault_ids: []`. The two resources it does reference are given as relative paths: `agent: "./agent.md"` for the agent definition and `environment_id: "./environment.yaml"` for the environment.